# Briefing: the Claude Science beta

**What happened.** On June 30, 2026, Anthropic announced in its changelog that Claude Science was available in beta. Claude Science is a new app for research work, and Anthropic describes it as "a workbench for scientists."

**What the app offers.** Anthropic names three capabilities. The first concerns tooling: Claude Science integrates the tools and packages that researchers use most, bringing them together in one app. The second concerns output: the artifacts it produces are auditable. The third concerns computing: the app gives researchers flexible access to computing resources. Anthropic's one-line summary of the release covers all three points: "A new app brings together the tools researchers use most, produces auditable artifacts, and runs jobs on your compute."

**Who can use it.** As announced, the beta runs on two operating systems, macOS and Linux. Four Claude plans are eligible: Pro, Max, Team, and Enterprise.

**A condition for organizations.** Being on an eligible plan is not always enough. Team and Enterprise carry an extra step, because an admin has to enable Claude Science on those two plans. A scientist whose lab has a Team or Enterprise plan therefore depends on the admin turning the app on. Anthropic states this requirement for Team and Enterprise only, and attaches no such step to Pro or Max.

**Status.** The release of June 30, 2026 was labeled a beta, so the platforms and plans listed here describe the app at that stage.